**Annotated marketing copy: what four taglines reveal about a Claude product's classification**

Launch copy often states plainly what end customers can do, which is the thing that decides whether an offering on Claude Platform is promptable or non-promptable. The four invented taglines below are annotated with the classification each one points to.

> "Describe any scene and watch it come to life."

A video generator that returns a video of whatever the customer described is a typical promptable offering. Its counterpart in text is the open-ended drafting tool, where customers request a document, direct edits to any part of it, and end up with text on any subject they steer it to.

> "Your meeting recap, your way. Tell it what you want, or chat with it afterward."

This recap is promptable if those features yield open-ended output. Tailoring the instructions in one's own words, prompting edits, and opening a chat each count. A version that simply delivers a summary, with instructions written only by the developer and closed to customer changes, is non-promptable for limited instructions.

> "Paste a link to any episode and get a summary."

Taken at its word, this is non-promptable: the tool summarizes what the customer links to and nothing else. The copy leaves one question for engineering. If a customer can place instructions inside the episode or document and Claude follows them, the summarizer is promptable.

> "Find the right jacket, and ask our assistant anything while you browse."

The first half describes a shopping assistant that returns catalog listings, which is non-promptable. The second half suggests that Claude's unrestricted replies appear alongside those listings, and a shopping assistant built that way is promptable.